Finding a flow-down clause in an AI vendor contract, one that passes the vendor's obligations on to its subprocessors, does not finish the review. The clause might not reach the particular term that was flagged, and the right to enforce it might belong only to the intermediate vendor rather than the customer. Quoting the clause, confirming its coverage and flagging its enforceability are the three actions assigned to Claude in this case by the `vendor-ai-review` skill in Anthropic's claude-for-legal repository.